`inputs`, `outputs`, `output_behavior` and `usage` are fields of a dream in the example response of List Dreams (`GET /v1/dreams`), a beta Claude API endpoint. The first two are arrays of entries that reference a memory store by ID, `output_behavior` has the type `create_new`, and `usage` holds four token counts.

```json
{
  "inputs": [{"memory_store_id": "x", "type": "memory_store"}],
  "output_behavior": {"type": "create_new"},
  "outputs": [{"memory_store_id": "memory_store_id", "type": "memory_store"}],
  "usage": {
    "cache_creation_input_tokens": 0,
    "cache_read_input_tokens": 0,
    "input_tokens": 0,
    "output_tokens": 0
  }
}
```